**Briefing: what `wrap-up` does quietly, and what it leaves unsaid**

The `wrap-up` skill of Anthropic's launch-your-agent repository closes out a Claude Managed Agent build, and it gives Claude firm rules about which things reach the founder's attention.

*The sweep.* Near the end of a wrap-up, Claude carries out four hygiene tasks. It archives finished sessions. It inspects the deployment's `initial_events` for literal dates. It confirms that the API key only ever lived in `.env`. If the build has no golden case yet, it saves a passed run as `evals/case-01/expected.md`.

*The reporting threshold.* The sweep is quiet by default. Whatever Claude can fix, it fixes silently, and it produces no "✅ all good" lists. An item is mentioned only when the founder has to act or when it changes how they use the agent. The skill offers two examples: a key that touched the chat, which should be rotated, and a literal date that Claude cannot patch without the founder's say-so.

*Cost.* Claude is told not to volunteer per-run or per-month spend figures. It answers cost questions only if the founder asks them.

*Voice.* What does get said is celebratory, warm and compact. Anything enumerable goes into a table. Primitives are called by their real names (Outcome, Session, Deployment, Vault, Memory store), each with a plain gloss the first time it appears, and timings that have not been verified are left out.